**`REQUEST_TIMEOUT` and `SECOND_REQUEST_DEADLINE_SECONDS`**

These Python constants set the timing of Anthropic's token refresh sample for Linked billing (Claude Platform OAuth, beta):

```python
import httpx2  # comes with the Anthropic SDK

REQUEST_TIMEOUT = httpx2.Timeout(10, connect=2)
SECOND_REQUEST_DEADLINE_SECONDS = 4  # keep this under the 10-second read timeout
```

The sample waits up to 2 seconds to reach `auth.claude.com` and 10 seconds for an answer. It sends a second request only within 4 seconds of the first. That leaves time to arrive within the 30 seconds allowed after a refresh token is replaced, and ensures a timed-out request is never sent again.